Wanting to be thorough, a developer of an invoice intake app listed every PDF library they knew in Claude's instructions: "You can use pypdf, or pdfplumber, or PyMuPDF, or pdf2image, or..." These instructions are part of an Agent Skill, a `SKILL.md` file that Claude reads when the task makes it relevant.

A long menu like this is confusing, and a Skill should not present multiple approaches unless that is necessary. The better pattern gives one default plus an escape hatch, meaning a named alternative for the specific case where the default does not fit:

````markdown
Use pdfplumber for text extraction:
```python
import pdfplumber
```

For scanned PDFs requiring OCR, use pdf2image with pytesseract instead.
````

Ordinary invoices now have a single route, pdfplumber, and scanned ones have a stated exception with the condition that triggers it.